**Q: Our agent nailed the morning briefing all week. I assume that means we can give it free rein on everything else now?**

No. Claude Academy's guidance for human-agent teams is to extend trust a step at a time and per kind of task. After an agent has handled one kind of task well several times in a row, the team widens what it may do on that task. A strong week of briefings is a good reason to let the agent do more with briefings, but that trust doesn't transfer to unrelated work. Each new kind of task needs its own run of good results before the agent's latitude there grows. A single success isn't the threshold either, since the condition is several good outcomes in a row.